**Checking whether a customer's funds cover linked usage**

A customer that bought credit can spend that prepaid balance on requests a platform marks as customer-paid. One that is billed monthly can have the usage land on its invoice. Credits that appear in the customer's agreement also count, as do billing corrections that Anthropic issues. Certain promotional credits do not, and the eligible set may be revised. Together these are the accepted ways for a Claude Console organization to pay under Anthropic's linked billing, currently in beta.